**Finding the numbers after the notebook output is gone**

Rafael, an analyst at a freight company, has been copying scores out of notebook cells into an email for his manager. After clearing the output by accident, he assumes the run is lost. He was following the Claude Cookbook guide "Retrieval augmented generation" (July 2, 2024), which builds Retrieval Augmented Generation (RAG) pipelines that let Claude answer from a knowledge base.

The Level 3 evaluation, covering summary indexing plus re-ranking with Claude, writes its results to disk when it finishes. It saves three files:

- `evaluation_results_level_three.json`
- `evaluation_results_detailed_level_three.csv`, which holds the detailed results
- `evaluation_results_level_three.png`

The run ends by printing "Evaluation complete" along with those three names. Rafael can attach the files and stop retyping figures. Repeating the evaluation takes a while and may hit rate limits, depending on his usage tier.